**Q: If I hook a language model up to Zoom chat, the user's message goes straight from Zoom to the model, doesn't it?**

Not in the pattern that the Zoom Team Chat skill describes. That skill, `build-zoom-team-chat-app` in the partner-built Zoom plugin for Claude, places the chatbot between the user and the large language model (LLM):

```
User Input → Chatbot receives → Call LLM → Send response
```

The user's input reaches the chatbot first. The LLM is called next, and the response is sent last. For working code, the skill points to its LLM Integration example, `examples/llm-integration.md`, which covers integrating Claude or GPT.